**Q: Weird one. After passing a pipe to srt with `--control-fd`, my parent process started getting `EAGAIN` on reads from that same descriptor. Why?**

The Anthropic Sandbox Runtime (srt) puts a pipe or socket given to `--control-fd`, its channel for config updates, into non-blocking mode. That flag lives on the open file description, not on srt's copy alone. Anything else holding the same description gets `EAGAIN` from its own blocking reads from then on.

Typical cases are a shell that opened the descriptor with `exec 3<fifo`, or a `pass_fds` of a descriptor that the parent goes on using. The fix is to give srt a dedicated, read-only end that nothing else reads from.